**Follow-up steps after deleting chats and a classic project**

*I've removed a classic project and all its chats through the Compliance API on Claude Enterprise. Do code artifacts and scheduled tasks need separate handling?*

Both do, and in different ways. Code artifacts outlive the chat: Delete chat leaves the ones Claude created in it, and also the ones a user created by sharing content from it. Remove them with the Delete code artifact endpoint.

Cowork scheduled tasks in a classic project are not deleted by Delete project, and no Compliance API endpoint deletes them, so you can't script that part. The user who owns a task can delete it in claude.ai. Other content, such as some files that Claude gave a user, can also remain after a delete.